Before approving a new tool, a legal operations manager at a shipping company has to write down exactly what comes with it. His question is simple: which parts does a lawyer use on request, and which part works on a timer?

The Regulatory Legal plugin for Claude includes six skills and one scheduled agent. The skills are `cold-start-interview` for initial setup, `comments` for open comment periods and their deadlines, `customize` for changing one part of the practice profile, `gap-surfacer` as the shared reference framework for gap and comment tracking, `gaps` for items flagged and not yet closed, and `matter-workspace` for managing the active matter. The agent is `reg-change-monitor`, which checks regulatory feeds on a schedule and posts a filtered digest. His inventory therefore has seven entries, and the scheduled one is the agent.